**mypy reports several missing type names under `anthropic` now that we're on Python SDK 1.x. Could I get the whole set of dropped transport and proxy types at once, so I can fix them in one pass?**

Four re-exported names were removed in `anthropic` Python SDK 1.x. Two were at the top level: `anthropic.Transport` and `anthropic.ProxiesTypes`. The other two were in `anthropic._types`: `AsyncTransport` and `ProxiesDict`.

Their replacements come from `httpx2`, the maintained, API-compatible fork of `httpx` that 1.x uses for HTTP. Annotate transports with `httpx2.BaseTransport` or `httpx2.AsyncBaseTransport`. For proxies, use `httpx2.Proxy` or a plain proxy URL string.

```python
import httpx2

def build_client(transport: httpx2.BaseTransport, proxy: httpx2.Proxy | str): ...
```

A project that imports `httpx2` directly, as this snippet does, should also declare it as a dependency with `httpx2>=2.0`.